**Isn't prompt caching a way to store Claude's replies?**

*I assumed each call saves its output for reuse.*

A request caches its own content, not the response it generates. Take the second call of a tool-use loop with thinking, with a breakpoint on the tool result:

```text
User: ["What's the weather in Paris?"],
Assistant: [thinking_block_1] + [tool_use block 1],
User: [tool_result_1, cache=True]
Response: [thinking_block_2] + [text block 2]
```

This call caches the user message, `thinking_block_1`, the `tool_use` block and `tool_result_1`. The newly generated `thinking_block_2` and text block 2 are not part of that cache write. Prompt caching on the Claude API also has no effect on output generation: the response is identical to what you would get without caching.